Someone checking the `waypoints` folder right after the intervention details are drafted should not expect `waypoints/02_protocol_draft.md` to be there, because that file is produced later, when Step 4 performs its concatenation. Likewise, `waypoints/intervention_metadata.json` stays as it was until Step 4 has finished. Leaving both files alone at this point is the stated behavior of Step 3 in the clinical-trial-protocol skill from Anthropic's anthropics/healthcare repository.